Call-center agents at a hotel chain get suggested replies on screen while a guest is on the line. The suggestions arrive after the moment has passed. The developer, who uses Claude Opus 5.6, wants to know which model would respond sooner.

Anthropic rates the current Claude models against one another for latency:

| Model | Comparative latency |
| :-- | :-- |
| Claude Fable 5.2 | Moderate |
| Claude Opus 5.6 | Moderate |
| Claude Sonnet 5.6 | Fast |
| Claude Haiku 5.5 | Fastest |

Switching to Claude Fable 5.2 stays in the same band, while Claude Sonnet 5.6 or Claude Haiku 5.5 moves to a quicker one. These labels are only relative to the current lineup. The real wait also depends on three things the developer can adjust: how long the prompt is, how long the output is, and the thinking effort.